**Q: Beyond events and attendees, does the Livestorm plugin for Claude have tools for account-level things like users and webhooks? I think I saw some.**

You did. The Livestorm listing in the Claude marketplace includes eight tools covering users, the organization, webhooks and jobs:

```
livestorm_create_user
livestorm_delete_user
livestorm_get_current_user
livestorm_get_organization
livestorm_create_webhook
livestorm_delete_webhook
livestorm_get_job
livestorm_list_job_tasks
```

Three are for users: `livestorm_create_user`, `livestorm_delete_user` and `livestorm_get_current_user`. The organization has a single tool, `livestorm_get_organization`. Webhooks come as a create and delete pair, `livestorm_create_webhook` and `livestorm_delete_webhook`. The two job tools are `livestorm_get_job` and `livestorm_list_job_tasks`.